Headcount ties out on the same day every close, so a saved reconciliation skill such as `/headcount-recon` can be run automatically in Claude Cowork. One condition applies to local files: Claude can reach a folder on your computer during the run only if the machine is on and awake and the Claude desktop app is open. The feature is the scheduled task, set up by asking Claude or through Scheduled in the sidebar.